A security engineer at an insurance claims platform plans to bring her company's own encryption key to Claude Platform next week. She wants the change window to go smoothly and asks what has to be ready first.

Two prerequisites come before attaching a customer-managed encryption key (CMEK). The organization should turn on the Compliance API, whose Activity Feed delivers audit events. It should also check that Anthropic has approved it for Access Transparency, the feature that records human views of covered content by Anthropic personnel.

Unless both are in place, Anthropic can refuse to attach the key. Her checklist therefore runs in this order: turn on the Compliance API, confirm the Access Transparency approval, and only then attach the CMEK. Finishing just one of the two preparations still leaves the attachment open to refusal.